**We're about to resell Claude features with zero data retention. Does promptable vs. non-promptable come into it, or is that only an EFS thing?**

It comes into it for both. The distinction matters when you offer your own customers (end customers) Enterprise Frontier Safeguards (EFS), and also when you offer them zero data retention (ZDR) on certain models. Promptable means end customers give Claude open-ended instructions and get open-ended output; non-promptable means your product limits either or both.

Pay closest attention in three situations:

- You want to serve end customers who aren't eligible.
- One product uses Claude in several ways, for example a recap and a chat.
- You intend to change what end customers can enter or see.